**claude.ai/code shows why a self-hosted session failed**

claude.ai/code displays the error for a Claude Code self-hosted session that fails immediately after a runner picks it up. Open the session there and read the message. If it shows that git couldn't authenticate, check the runner's git credentials. A runner is the process you deploy inside your network to run cloud sessions, and self-hosted environments are in public beta on Team and Enterprise plans.